**Connecting MCP servers only when a skill runs**

A host can keep certain Model Context Protocol (MCP) servers disconnected until the moment a particular skill is invoked. For this to work, the skill file states the servers that the skill requires, and the host treats the invocation as its trigger to connect them. The arrangement combines agent skills with dynamic server management, MCP's pattern for on-demand server connections.